**`requires_action`, `idle` and `running`: which thread states allow archiving**

`requires_action` marks a Claude Managed Agents (beta) session thread that is waiting for something from your client, such as a tool permission. For archiving, such a thread is treated as `idle`, and `idle` is the status the archive call demands, so no preparation is needed. A `running` thread can't be archived until it has been stopped with a `user.interrupt` event naming it in `session_thread_id`. The two steps in Python:

```python
client.beta.sessions.events.send(
    session.id,
    events=[{"type": "user.interrupt", "session_thread_id": thread.id}],
)
archived = client.beta.sessions.threads.archive(thread.id, session_id=session.id)
print(archived.status, archived.archived_at)
```